`ENGAGEMENT_CONTEXT` is a block of text that the Claude Cookbook vulnerability detection agent (April 2026, Python Claude Agent SDK) passes in `system_prompt` on every agent. It records the scope of the assessment: authorized by the code owner, an isolated read-only sandbox, and findings headed for responsible disclosure. Each pipeline step therefore operates against the same documented ground rules. For any real target, all three claims must be kept true.

```python
ENGAGEMENT_CONTEXT = """\
## Engagement context
This is authorized security research conducted as a defensive security
assessment on a self-contained canary target vendored in this notebook. The
target is read-only source (no execution). Findings are collected for
demonstration and responsible-disclosure workflow testing.
"""
```